**Q: I thought fast mode always needed a beta header. Do I keep sending it after moving from Claude Opus 5 to Claude Fable 5.2?**

You don't need to. On Claude Opus 5, fast mode (`speed: "fast"`) is a research preview that requires the `fast-mode-2026-02-01` beta header. Claude Fable 5.2 supports fast mode in Messages API requests on the Claude API with no header, and requests that still include it continue to work. Claude Mythos 5.2 likewise supports fast mode in Messages API requests without the header.

Two cases call for deleting `speed: "fast"`. Take it out in Claude Managed Agents, and take it out if fast mode isn't listed as available for the model you're moving to.